**Product info: done. Sample chats: done. Anything else belong in a Claude customer support prompt?**

Yes, explicit dos and don'ts. Anthropic's customer support agent guide says the prompt should also carry any important instructions on how Claude should interact with the customer. You may not need to invent these from scratch, since they might draw from your brand guardrails or your support policies.

The guide's Python example for Acme Insurance gives these instructions their own string constant in `config.py`, named `ADDITIONAL_GUARDRAILS`, separate from the product text and the samples. One "do" in it is to politely state that an unlisted insurance type isn't provided. One "don't" is to avoid mentioning any competitor's products or services. Samples can illustrate guardrails too, and the guide uses written rules alongside them.